Shard-then-merge is the fix that Anthropic's Claude Code Migration Kit adopted for parallel inventory work. In Run 2 of the kit's test runs (C → Rust, 2026-06-11), five inventory classifiers ran in parallel and contended on one shared TSV file. One of them stalled mid-append, and the user had to notice it. According to the kit's RUN-NOTES.md, the replacement approach pairs shard-then-merge with mechanical line-count receipts and a self-healing progress invariant. The receipts come from this command:

```
wc -l
```